Before starting a take-home essay, a first-year student wants to know whether he may brainstorm with the Claude account that came with his enrollment. He reasons that having the login must mean every use is acceptable.

He should check his university's rules first. A university may have its own internal policies regarding usage of Claude for Education, the commercial Anthropic product behind his campus account. Anthropic directs users to refer to their university's policies for guidance. A university may or may not have written such policies, so his step is to look up what his own institution has published about using Claude for Education. If he still has questions about the account after reading them, his university's administrator or administrators are the people to contact.